If a Claude API conversation suddenly restarts its prompt cache and the thinking from earlier turns is gone, a change of model midway through can explain both. The cache restart comes with the switch, while the loss of the previous model's thinking occurs for many pairs of models. The component that causes this is a router that moves one conversation between Claude models, which is why the model is better chosen once per conversation.